**"Variant 3 is more consistent" needs a table**

A sentence claiming that one version of a Claude-powered app gives steadier answers across repeated eval runs is only a description, and the user cannot check it. Consistency across reps has no single row to sit on, and the same goes for anything else calculated over many cases. The `/claude-api hillclimb` workflow handles these values by listing them variant by variant in a comparison table, so the saved record itself carries the numbers. That table is written to `metrics.md`, and the full HTML viewer displays it.